**A third-party API key in our vault may have leaked. Is deleting the credential enough?**

**Answer:** No. Rotate the key at the service that issued it whenever it might be exposed.

Archiving or deleting a vault or credential in Claude Managed Agents (beta) does help: it removes the secret from running sessions with no restart required. That step has limits, though:

- The removal can take effect after a delay.
- A token the agent already fetched with the secret stays in the sandbox.
- The sessions keep running, so interrupt them with `user.interrupt`.

For example, if the agent exchanged the key for a token earlier in the session, deleting the credential leaves that token where it is.